**Q: Tweaked a per-call setting on one Claude API request. Faster, and the reply looked fine. Win?**

Not yet. The timing tells you the wait fell for that request shape, and it carries no information about answer quality. Timing a single request is a legitimate way to see whether a per-call setting, caching or a shorter prompt saves seconds, but it settles only the speed half of the question.

Before you call the change a win, run it through your project's eval, the task set that scores whether answers are still good enough. A win on a Claude API workload needs both results: the eval shows quality held, and a measurement shows the wait fell. Until the eval has run, report the timing as "quality not checked".